Nearly 70% of organizations cite technical debt as a primary inhibitor on their ability to innovate. The number comes from a Protiviti survey, and in specific industries the share that calls technical debt a blocker to new feature development is higher. Anthropic reports the finding in The Code Modernization Playbook, where it supports the argument that rising technical debt and security risks are holding back digital transformation.